`input_schema` is a hand-written array in a PHP tool for the tool runner, the beta helper in the Claude API's PHP SDK that executes Claude's tool calls. It holds `'type' => 'object'`, a `'properties'` map and a `'required'` list; each property has a `type` and may add `description` or `enum`. The accompanying `run` closure is typed to return a string, so structured data passes through `json_encode` and a number gets a `(string)` cast.

```php
$getWeather = new BetaRunnableTool(
    definition: [
        'name' => 'get_weather',
        'description' => 'Get the current weather in a given location.',
        'input_schema' => [
            'type' => 'object',
            'properties' => [
                'location' => ['type' => 'string', 'description' => 'The city and state, e.g. San Francisco, CA'],
                'unit' => ['type' => 'string', 'enum' => ['celsius', 'fahrenheit']],
            ],
            'required' => ['location'],
        ],
    ],
    run: fn (array $input): string => json_encode([
        'temperature' => '20°C',
        'condition' => 'Sunny',
    ]),
);
```